**Q: I found SEP-991 while reading about MCP auth. Can I implement straight from it?**

Treat it as background. SEP-991, titled "Enable URL-based Client Registration using OAuth Client ID Metadata Documents", is a Standards Track proposal for the Model Context Protocol (MCP). Paul Carleton and Aaron Parecki wrote it, and it was created on 2025-07-07. Its status is Final, so it is preserved as a historical record of the design as it was accepted. Any protocol changes made after finalization do not appear in it. For the authoritative requirements, work from the current MCP specification and its changelog, and read SEP-991 when you want the original design and the reasoning behind it.